`peering_number` is the resource name in three Zoom Phone Provider Exchange scopes that change peering phone numbers. The Zoom plugin's granular OAuth scopes reference (`granular-scopes.md` in anthropics/knowledge-work-plugins) gives `phone:write:peering_number` for "Add peering phone numbers", `phone:update:peering_number` for "Update peering phone numbers" and `phone:delete:peering_number` for "Remove peering phone numbers". None of the three is listed bare; each appears only with `:admin` or `:master` appended, as in `phone:write:peering_number:admin`.